Some Claude Enterprise organizations buy no usage credits in advance, get charged each month for what they already consumed, and make the payment through AWS. That combination applies when the Enterprise plan was purchased through AWS Marketplace. Apart from AWS handling the payment, it matches sales-assisted Enterprise billing, which is also monthly in arrears.